**The `frontend-webapp-builder` example in skill-creator**

`frontend-webapp-builder` is the example that Anthropic's skill-creator skill, in the financial-analysis plugin of the financial-services repository, gives for bundling an asset. Assets are files used in the output that Claude produces, such as templates. The example skill serves queries like "Build me a todo app" or "Build me a dashboard to track my steps." Writing a frontend webapp requires the same boilerplate HTML/React each time, so an `assets/hello-world/` template containing those boilerplate project files would be helpful to store in the skill.